**What do I tell Claude Cowork to get a market size estimate?**

*First time using Cowork. Do I have to spell out the formulas, and how do I get files instead of a chat reply?*

Your part of the request has two pieces: describe the market you are sizing, and specify the outputs you want. Typical outputs are a PowerPoint presentation, an Excel workbook with detailed methodology, and a Markdown source document with citations. The formulas are not something you have to supply, because Claude handles the methodology. When the work is done, Claude Cowork (a workspace in Claude) saves the finished files to your computer, so what you receive is the set of documents that you named in the request.